A product manager at a software startup wants the company's support bot to answer from its own help articles, and she is drafting a checklist of what must exist on Amazon's side before the engineers begin.

The Claude Customer Support Agent quickstart, from Anthropic's anthropics/claude-quickstarts repository, handles this with Retrieval-Augmented Generation (RAG) through Amazon Bedrock: the app retrieves context from a knowledge base during conversations. Her checklist needs three items. The company must have an AWS account with Bedrock access. It must create a Bedrock knowledge base in the AWS region it wants. And it must index its documents or sources in that knowledge base, which here means the help articles. With those ready, an engineer adds the knowledge base's ID and name to the `knowledgeBases` array in `ChatArea.tsx`, so the app uses it for context retrieval.